**Does the API have to query my MCP server for its tools on every single turn after I add it?**

It doesn't have to. After you add an MCP connector server mid-conversation (beta, Claude Messages API), the response includes an `mcp_tool_listing` block recording the tools that the API fetched. Return that assistant message unchanged in your next request, listing block included, and keep sending both beta headers: `inline-tools-2026-09-15` and your one `mcp-client` header (`mcp-client-2026-09-15` or `mcp-client-2026-11-21`). The API then uses the list in the block and does not ask the server again. If you would rather decide the list yourself, you can pin the MCP server's tool list.